Incident response assistance, in Anthropic's article "How to scale agentic coding across your engineering organization," refers to SRE and DevOps teams building agents that help diagnose and address common operational issues. The article distinguishes two kinds of incident. Routine incidents can often be handled with less manual intervention, while human oversight remains important for complex problems.